Deciding and executing are separate jobs once a Go program uses the session tool runner for Claude Managed Agents. Executing an allowed custom tool, such as one that runs tests, belongs to the runner made by `client.Beta.Sessions.Events.NewToolRunner`, so the event loop should not run the tool itself. Deciding whether a paused call is allowed or denied belongs to the event loop, which sends its answer as `OfUserToolConfirmation`. The part of the loop that makes this decision is its `ask` branch, and it must be kept.